Each week, 17.3 hours of the average developer's time go to technical debt, bad code and maintenance work like debugging and refactoring, hours that are not spent building. That figure is McKinsey's. It appears in the discussion of decreasing developer productivity in The Code Modernization Playbook, Anthropic's guide, which describes those hours as a maintenance burden on engineering teams.